**Q: New to Managed Agents here. The webhook-demo agent file in claude-quickstarts has two metadata lines with "anthropic" in their names. Will something break if I delete them?**

Both are marked safe to remove. They appear in the frontmatter of `webhook-demo.md`, the part that `ant apply` sends as the agent's configuration:

```yaml
metadata:
  anthropic_quickstart: self-hosted-sandboxes/webhook-demo
  anthropic_cookbook: claude-quickstarts/self-hosted-sandboxes
```

The first key, `anthropic_quickstart`, names the example within the quickstart. The second, `anthropic_cookbook`, tells Anthropic which quickstart the agent came from. The entry in that file that you do need to keep is the toolset, `type: agent_toolset_20260401` under `tools`, which the file marks as required.